**One Claude Desktop machine profile per Mac**

The machine profile, which an MDM installs for the whole computer, should hold the complete Claude Desktop configuration, and each Mac should receive exactly one. A Mac may also have a user profile for the app, installed for a single account. In that case, copy the keys that you still need from it into the machine profile first, and remove the user profile afterward.